Someone spots a typo in an instruction that a grant-writing assistant sent midway through a session with Claude Fable 5.2, and corrects it in the stored transcript. Meanwhile the budget sub-agent saves none of these instructions and regenerates them from the current figures.

Both habits break preserved thinking, the Claude API check that matches each `thinking` block against the conversation that produced it. A reminder, or any other mid-conversation `role: "system"` message, joins that record once it is sent. Rewording it, rebuilding it from current state or deleting it is an edit like any other, and the reasoning after it is dropped or the request fails.

The app persists each such message with the transcript and replays it unchanged, in sub-agent transcripts as well as the main one. A correction or a new budget figure goes out as a newly appended message, with the typo left in place.